A version of `unknown` in Claude Code's JSON plugin list means a plugin that isn't a marketplace install has no `version` in its manifest. Such plugins otherwise show the manifest value, while marketplace installs show what Claude Code computed at install. The scope values also vary by plugin kind: session-only plugins report `session`, claude.ai-synced ones report `synced`, built-in ones `user` or `managed`, skills-directory ones `user` or `project`, and installs any of `user`, `project`, `local`, or `managed`. These values fill the `version` and `scope` fields of `claude plugin list --json`.

```bash
claude plugin list --json
```